**Why an Admin API key fails against MCP tunnels endpoints**

An Admin API key cannot authenticate a call that creates a tunnel, registers a certificate or rotates a tunnel token, because Claude Platform's MCP tunnels endpoints (research preview) do not take that kind of credential. What they require is an access token exchanged through Workload Identity Federation, abbreviated WIF. For requests under `/v1/tunnels`, the scope that token needs is named `workspace:manage_tunnels`.